**Q: App installed org-wide, Slack page switch on, yet Claude Tag refuses in a Grid channel we share with an unpaired workspace. What else can block it?**

The guest check is a likely cause. An unpaired workspace is one in your Slack Enterprise Grid that isn't paired to any Claude organization. In a channel shared between such a workspace and one paired to your organization, Claude Tag runs the guest check first wherever guest access, the **How should Claude work in channels with guests** setting, is at its default **Restrict**. That check can refuse the reply, for example when the app hasn't been added to the unpaired workspace. Review the guest access value and confirm whether the app is in that workspace.